An on-call engineer at an online tutoring platform is paged because Anthropic reports the company's bucket as unhealthy. The runbook has no entry for this, and her instinct is to repair it quietly.

The bucket is customer-owned storage on the Claude API, and `GET /v1/organizations/external_storage/{external_storage_id}` (header `anthropic-beta: efs-2026-10-01`) shows `status.healthy` as `false`. This means it failed the latest daily check that reached a result. The runbook needs three steps:

1. Tell the Anthropic account team immediately, once per failure. The urgency is that Sealed Safety Data, which Anthropic writes to the bucket, might be lost if it doesn't get there.
2. Fix the bucket.
3. Fetch the bucket again about a day after `status.last_checked_at`, the time of that check.

If `status.healthy` remains `false` on the recheck, she goes back to step 2. The same failure needs no second report.